A hobbyist wants to reach his agents from claude.ai in the browser, so he starts the network version of his server. He picked a short password for it, and the process exits at once.

The error is `FATAL: MANAGED_AGENTS_MCP_TOKEN must be set`, from the HTTP mode of the TypeScript MCP server for Claude Managed Agents (anthropics/claude-quickstarts, `managed-agents/mcp-server-typescript`). The token is the bearer token that gates access to the server over the network. The server stops with this message when the token is missing from `.env` or is shorter than 32 characters, so a short value produces the same error as no value. The start command loads `.env` from the quickstart's directory:

```bash
bun run http
```

He needs a token of at least 32 characters in that file.